The Claude for Manufacturing plugin, found in the anthropics/claude-plugins-official repository, does not write to a plant's own dashboard. Its shared guidance file, `command-center.md`, acknowledges that some plants keep a genuine command-center page in SharePoint or in a BI (business intelligence) tool, and it says that the plugin still does not write to that page. The division of labour stays fixed: the plugin produces the page content, and the person pastes it into the plant's dashboard.